Adaption is a plugin in the Claude marketplace that links Claude to a user's Adaption account. Once connected, the user can prepare training data and fine-tune models without leaving the conversation. The plugin covers five kinds of data work: importing, adapting, augmenting, translating and generating. It also handles the training side, launching training runs and monitoring them while they progress.